Trying to change what a connector, desktop extension or local Model Context Protocol (MCP) server can reach in Claude Cowork by allowlisting its service's domain won't work. Those components fall outside the network settings that govern shell commands, so entries in **Add a website** or **Additional allowed domains** leave them unchanged. Plugin-added MCP servers, a plugin's connectors among them, might behave differently when Claude runs them inside Cowork's virtual machine or connects to them from there.